A setup guide written last year for a pharmacy chain's shelf-label generator says to make a credential that lasts forever. The developer following it opens the API keys page in the Claude Console and finds that choice missing, and a custom date far in the future isn't accepted either.

That matches what happens in an organization that has a maximum expiration policy. With such a policy, the Console drops the **Never** option for new Developer API keys, the secrets sent with each request to Claude. It also caps the presets (3 hours, 1 day, 7 days, 30 days) and any custom date at the policy's maximum.

The developer should pick an expiration inside the limit and plan a replacement key. A key's expiration is fixed at creation, and once it passes, requests return a 401 `authentication_error`.